**Recognizing that Anthropic turned installed mods off**

Anthropic can switch off installed Claude Code mods remotely, and Claude Code signals that state with the phrase `the rollout switch served off`. The text in front of the phrase depends on where you read it. In output from `claude plugin test`, the prefix is `hooks modules are turned off in this process:`. In a debug-log refusal for a specific mod, the prefix is `hooks modules are turned off for installed plugins in this process:`.